Every Monday, Grace opens several advertising dashboards one after another to see how a cosmetics brand's campaigns performed. Two accounts are on Google, one is on Bing and one is on Yahoo! JAPAN, and she would prefer a single overview.

With the Windsor.ai for Search Ads plugin installed in Claude, she can run one slash command:

```
/campaign-report
```

It produces a campaign performance report across every connected Google Ads, Microsoft Ads (Bing Ads) and Yahoo! JAPAN Ads account. The word "connected" is the condition: the report spans the accounts that have been linked through Windsor.ai. Grace should first connect all four of hers, which the plugin's `search-ads-get-started` skill handles. Once that is done, `/campaign-report` covers the brand's campaigns on all three platforms.